An existing `client.messages.create()` call in TypeScript needs two edits before context editing, a Claude API beta feature, is enabled for it. The method moves under the `beta` property of the Anthropic SDK client, and a `betas` array is added to carry the feature's beta header. That header speaks of context management and ends in a date: `context-management-2025-06-27`.

```typescript
const client = new Anthropic();

const response = await client.beta.messages.create({
  max_tokens: 1024,
  messages: [{ role: "user", content: "Hello, Claude" }],
  model: "claude-opus-5-6",
  betas: ["context-management-2025-06-27"]
});
```